**Does Claude's browser use tool work with zero data retention?**

It is eligible for zero data retention (ZDR), with one condition: restrictions apply to the models Anthropic designates as Covered Models, so check whether your chosen model is one of them.

The browser use tool (`browser_toolset_20260801`) has Claude request actions that your application performs in its own browser. The browser session, along with downloads and uploaded files, remains in your environment. Anything you send back to Claude, such as screenshots, page text and tab state, becomes part of the API request content. That content is handled under your ZDR arrangement when you have one, and under the standard retention policy when you don't.